Your Anthropic account team handles access requests for self-hosted Claude Managed Agents, so contact them to ask for it. Members of a Claude Console organization that has access already take a different path: they sign in to the Claude Console at https://platform.claude.com and switch to the organization that holds the access.